**Switching a request from the slides skill to the PDF skill**

Moving a Claude Messages API request from one Anthropic pre-built Agent Skill to another means changing a single value. A skill is a package of instructions and files for one kind of task, and the object that identifies it has three fields. The fields `"type": "anthropic"` and `"version": "latest"` remain the same for `pptx`, `xlsx`, `pdf` and `docx`. The field that changes is `skill_id`, shown here in Python next to the required code execution tool:

```python
container={"skills": [{"type": "anthropic", "skill_id": "pdf", "version": "latest"}]},
tools=[{"type": "code_execution_20260521", "name": "code_execution"}],
```